**Q: What is the Files.com listing in the Claude marketplace? I saw the name but don't know what it adds.**

Files.com appears in the Claude marketplace under the tagline "The Secure File Orchestration Platform". What it offers there is an MCP connector, an integration that gives Claude a set of tools for working with an outside service. In this case the service is your own Files.com site: the connector brings that site into Claude. The listing page has an "Add to Claude" link and names the tools that the connector provides, such as `Find_File`, `Copy_File` and `Create_Folder`. Claude's reach is limited to the files and folders that your connected Files.com account is authorized to use.